An array reaching a visitor written only for numbers makes `accept(...)` throw in the Anthropic Java SDK, and the same goes for a string, an object or a missing value. One remedy is to implement the matching `JsonValue.Visitor` methods: `visitArray`, `visitString`, `visitObject` and `visitMissing`. The other is to override the method that all unimplemented ones fall through to, which throws unless replaced. That method is `visitDefault`.

```java
// raw is a JsonValue; any non-number falls through to visitDefault, which throws
String result = raw.accept(new JsonValue.Visitor<>() {
    @Override
    public String visitNumber(Number value) {
        return "It's a number!";
    }
});
```